`claude-platform` is the string that marks a tool as coming from the Claude Platform docs MCP server, the recommended source of current Claude Platform documentation. The string has to appear in the name of the server that provides the tool. A matching tool name proves nothing: `search_docs` offered by some other server is a different tool. Claude Code builds a tool's full name by starting with `mcp__` and the server name, as in this example:

```
mcp__claude-platform-docs__search_docs
```